When one of Beatriz's agents went quiet, she could not say whether it had finished, failed or run out of turns. She operates a document-sorting service and needs each ending to be recognisable.

The `run_agent` loop in the Claude Cookbook's async multi-agent orchestration recipe (Anthropic Python SDK, asyncio) decides from each response's `stop_reason` and records the outcome in `hub.status`, the shared per-agent status table:

```python
if resp.stop_reason == "end_turn":
    hub.status[name] = "done"
    return "".join(getattr(b, "text", "") for b in resp.content)
if resp.stop_reason != "tool_use":
    raise RuntimeError(f"unexpected stop_reason: {resp.stop_reason}")
```

On `end_turn` the agent is marked "done" and its text is returned. On `tool_use` the loop continues, and any other stop reason raises a RuntimeError. Any exception marks the agent "crashed" and is re-raised. After `max_turns`, 20 by default, the agent is also marked "done" but returns a notice like `[helper1 hit max_turns=20]`, so Beatriz reads the return value to tell that ending from a normal finish.